One signing recipe has to serve every franchise of a bowling-alley league app, and the franchises' servers mix old and new OpenSSL releases. The developer's draft copies extensions from the signing request with `-copy_extensions`.

That option exists only in OpenSSL 3.0 and later. For a hand-signed server certificate for MCP tunnels on Claude Platform (research preview, Anthropic Helm chart in manual mode), the extensions belong in a file passed with `-extfile`, which also works on OpenSSL 1.1.x:

```bash
cat > data/tls.ext <<EOF
subjectAltName = DNS:${TUNNEL_DOMAIN},DNS:*.${TUNNEL_DOMAIN}
authorityKeyIdentifier = keyid,issuer
extendedKeyUsage = serverAuth
EOF

openssl x509 -req -in /tmp/server.csr \
  -CA data/ca.crt -CAkey data/ca.key -CAcreateserial \
  -out data/tls.crt -days 90 \
  -extfile data/tls.ext
```

The file supplies three things: the SAN with the required wildcard, the authority key identifier, and the server-authentication key usage. `/tmp/server.csr` is the signing request made beforehand with `openssl req`.